**Saving a streamed Claude reply to conversation history in Java**

A support chat built on the Anthropic Java SDK streams each answer so that users can read along, and it also wants to store the finished answer. Streaming delivers individual events, so the finished answer has to be put together from them. The SDK has a helper for that job. Hand it the events as they are processed, and it builds a `Message` resembling the one a non-streaming call to the Claude API returns. The helper to import is `com.anthropic.helpers.MessageAccumulator`.